**How to check a genome and launch an nf-core run with the nextflow-development skill**

The nextflow-development skill, part of the bio-research plugin in Anthropic's knowledge-work-plugins repository, runs nf-core bioinformatics pipelines (rnaseq, sarek and atacseq) with Nextflow. Its Step 5, "Configure & Run", comes after the environment check and test profile have passed and a samplesheet, the CSV file listing the input samples, has been created.

**1. See whether the reference genome is installed.** Download it only if the check shows that it is missing.

```bash
python scripts/manage_genomes.py check <genome>
# If not installed:
python scripts/manage_genomes.py download <genome>
```

The skill lists five common values for `<genome>`: GRCh38 for human, GRCh37 as the legacy option, GRCm39 for mouse, R64-1-1 for yeast and BDGP6 for fly.

**2. Launch the pipeline on the real data** once the user has confirmed the genome and the pipeline-specific options.

```bash
nextflow run nf-core/<pipeline> \
    -r <version> \
    -profile docker \
    --input samplesheet.csv \
    --outdir results \
    --genome <genome> \
    -resume
```

Four flags in this command are singled out as key. `-r` pins the pipeline version. `-profile docker` runs the pipeline with Docker, and `singularity` replaces `docker` on HPC (high-performance computing) systems. `--genome` expects an iGenomes key. `-resume` continues the run from a checkpoint.

**3. Pick up again after a failure.** The skill's quick reference gives this command for resuming a failed run:

```bash
nextflow run nf-core/<pipeline> -resume
```